**Q: Event-driven coordination between agents: what is it?**

A: It is a collaborative multi-agent pattern described in Anthropic's "Building Effective AI Agents" guide, in the chapter on common architecture patterns. Collaborative systems are those where autonomous agents coordinate as peers, with no central authority directing them. In the event-driven variation, events serve as a shared language among the agents. Each event acts as a structured update, and these updates let agents do three things: interpret instructions, share context and coordinate tasks. The guide lists the pattern alongside group chat orchestration and blackboard architectures.